**What happens right after an attach request for a Claude Tag Bundle goes through, and do I risk duplicates by sending it twice?**

Claude Tag tells the sessions running in that Slack channel or workspace that their access changed. This holds for both kinds of attachment, channel and workspace.

Duplicates are not a risk. Each attachment of a Bundle (a named set of access for Claude) is called a Bundle target, and attaching the same Bundle in the same place again returns the Bundle target that already exists. If Support tools is already on your support channel, a repeat request hands back that channel's existing target. All of this is part of the Claude Tag API, a beta offered only to Claude Enterprise organizations.